**`_guard(self, route)` on a `BetaAbstractBrowserToolset20260801` subclass**

`_guard` is a method you add to a Python driver for the beta browser toolset to filter page requests. Playwright calls it once it is registered with `context.route("**/*", self._guard)`. It reuses the URL policy's `is_allowed`, an example check that isn't production grade:

```python
import re
from urllib.parse import urlsplit

ALLOWED_HOSTS = ("example.com", "iana.org")
SCHEME_PREFIX = re.compile(r"[a-z][a-z0-9+.-]*:", re.IGNORECASE)


def is_allowed(url: str) -> bool:
    if url.lower() == "about:blank":
        return True
    with_scheme = url if SCHEME_PREFIX.match(url) else f"https://{url}"
    try:
        parts = urlsplit(with_scheme.replace("\\", "/"))
    except ValueError:
        return False
    host = parts.hostname or ""
    listed = any(host == name or host.endswith(f".{name}") for name in ALLOWED_HOSTS)
    return parts.scheme in ("http", "https") and listed


class MyBrowser(BetaAbstractBrowserToolset20260801):
    ...

    def _guard(self, route):
        if not is_allowed(route.request.url):
            return route.abort("blockedbyclient")
        route.continue_()
```

The hook never sees WebSocket handshakes, service-worker requests or redirect hops.